Reading a flagged message through the Safety Cases API, whichever workspace of the organization it comes from, takes a tightly controlled Workload Identity Federation rule. The rule is made in the Claude Console by an organization admin and targets a service account whose organization role is `admin`. Later edits to the rule, and changes to its issuer's signing keys, are reserved for organization admins. The rule's `oauth_scope` is `flagged_messages:read`.